Amara is wrapping a few administrative calls in a small internal helper for her research lab. One function should put a workspace on a telemetry destination's list, and she is deciding which arguments it needs.

The Claude API's Add a Telemetry Destination Workspace endpoint takes two path parameters, both strings. `destination_id` is the ID of the destination and looks like `tdst_...`. `workspace_id` is the ID of the workspace to add and looks like `wrkspc_...`. They appear in that order in the URL:

```
POST /v1/organizations/telemetry_destinations/{destination_id}/workspaces/{workspace_id}
```

The endpoint also accepts an `anthropic-version` header, which is an optional string, for example `anthropic-version: 2026-10-21`. Amara gives her function two required string arguments and one optional version argument. The differing prefixes make it easy for her to spot swapped IDs.